A junior programmer at a bicycle shop has been asked to let customers type their card numbers on the order page and spread the cost of an expensive bike over time. He has never built a payment form and would like advice and sample code to learn from.

The PayPal plugin for Claude, listed in the claude.com plugin marketplace, includes a skill called `paypal-best-practices`. It provides PayPal integration guidance, code examples and best practices. Its listed uses include checkout, card fields, BNPL (buy now, pay later), Pay Later, Venmo, subscriptions, invoicing, disputes, payouts, webhooks, APMs (alternative payment methods), JS SDK v5 and JS SDK v6. His tasks fall under checkout, card fields and Pay Later. Both SDK versions are named, so the skill applies whichever of the two the shop uses. The skill comes with the plugin, which he gets through the listing's "Add to Claude" link.